After a tool sends back its output, Claude Opus 5.5 has two possible next moves: another tool call or a final answer. Either move can be preceded by thinking about the output that just arrived. The alternative pattern is a single round of thought at the start of the turn and none afterward. Claude Platform calls the first pattern, where thought happens between tool calls, interleaved thinking.